Wei tests a React Native app for a language school. He likes to tap the "Join class" button the instant the app opens, and he asks the developers what guards against a tap that arrives before the video setup has finished.

For apps built on the Zoom Meeting SDK, the Zoom plugin for Claude (partner-built, in the anthropics/knowledge-work-plugins repository) puts a check at exactly this point in its recommended lifecycle. After `initSDK` has run once to initialize the SDK, the app checks `isInitialized()` before meeting actions. The actions that follow in the flow are `joinMeeting` for a participant and `startMeeting` for a host.

Wei writes his test case accordingly: the button's handler should consult `isInitialized()` first and reach `joinMeeting` only after that check.